Two choices, not three, are what a business owner gets at the end of the email digest: release every drafted reply together, or look through the replies individually. A worked example with 11 drafts phrases it as "Send all 11 drafts, or review them one at a time?" This single question is called the approval prompt, and it is the last of the digest's parts in inbox-manager, one of the skills in Anthropic's Small Business plugin.